**`user_actor` in a compliance review item**

`user_actor` is one type of the `actor` field in items from `GET /v1/compliance/review/items/{item_id}`, the Claude API's beta Compliance API endpoint for flagged messages. It stands for a user, who can be the signed-in user who sent the message, the user that the sending API key is linked to, or the creator of a key in a Claude Code Workspace. `user_id` holds a `user_...` ID. `email_address` is filled only for a current member of an organization that the API key can read.